If you want to run the full service rather than just the sandboxes, keeping agents, sessions, and their history on your own systems, contact your Anthropic account team and ask for self-hosted Claude Managed Agents. It goes further than the self-hosted sandbox in Managed Agents (beta). One default remains: conversation history and tool results accompany each model request to Anthropic.